Mireille runs IT for an architecture firm, and every Monday she emails staff how much of the monthly AI budget is gone. Few people read the email, and she wants the figure in front of them while they type.

Claude Desktop on third-party (3P) has a status line for this: one line of the organization's own text, such as budget used or a data-handling label, above the message box in the Claude and Code tabs. Mireille installs a program on each user's device, Claude Desktop runs it, and the first line the program prints appears there, for example "82% of $500 used this month". The status line needs Claude Desktop 4.4212.0 or later and stays off until she sets the `sessionStatusLine` key to point at her program:

```json
{ "sessionStatusLine": { "command": "/opt/example/bin/status-line" } }
```